**Setting up exact-term search over chunks**

Searching text chunks for an exact term such as an incident ID takes three moves in Python: create a store, loop over the chunks to add each one, and send the question to the store.

```python
# Create a BM25 store
store = BM25Index()

# Add documents to the store
for chunk in chunks:
    store.add_document({"content": chunk})

# Search the store
results = store.search("What happened with INC-2023-Q4-011?", 3)
```

In Anthropic's Claude with Google Cloud's Vertex AI course, the store that does this work is `BM25Index`, an implementation of the BM25 lexical search algorithm.